The usage and cost endpoints of the Claude Enterprise Analytics API (`user_usage_report`, `user_cost_report`, `usage_report` and `cost_report`) were in beta as of May 7, 2026, for Claude Enterprise organizations on consumption plans. Seat-based plans come with a limit: for them, the cost data only covers extra usage. What the cost figures include therefore depends on which type of plan the organization has.